The Kubernetes shutdown sequence for an old release of self-hosted Claude Managed Agents has four steps:

1. Let sessions finish.
2. Gracefully stop the sessions of any workers that run outside the sandbox chart.
3. In every environment, stop the dispatcher (the component that manages sandboxes) and delete the sandbox pods.
4. Stop the servers.

Before step 1, turn off automated sync in Argo CD or a similar tool if one manages the deployment, because it can undo your changes and restart what you stop. Keep sync off until everything runs again and the tool's source matches what you deployed.